If an older artifact is available in the Claude Desktop app but not on web, its creation date explains why. Anything made in Claude Cowork as a live artifact before August 19, 2026 is limited to the desktop app. Web access, alongside desktop, applies to artifacts with a creation date of August 19, 2026 or later.